**We're on Claude Haiku 4.5, which has no adaptive mode. Are we locked out of having Claude think after each tool result?**

You aren't. That behavior is interleaved thinking, and with manual extended thinking (`thinking: {"type": "enabled", "budget_tokens": N}`) you get it by adding the `interleaved-thinking-2025-05-14` beta header to your Claude API request.

The header works on four models:

- Claude Haiku 4.5 (`claude-haiku-4-5-20251001`)
- Claude Sonnet 4.6, where the header is deprecated
- Claude Opus 4.5, which is deprecated on Anthropic-operated platforms
- Claude Sonnet 4.5, which is retired except on Amazon Bedrock (`bedrock-runtime`)

Claude Opus 4.6 is absent because only adaptive thinking interleaves on that model. Claude 4.7 and later models don't support manual extended thinking and return a 400 error for it.